An operations checklist for a snowplow-dispatch product has a blank line: when and where do we confirm that the agent server can reach its secrets? The product runs self-hosted Claude Managed Agents on several kinds of install.

The answer is `cma-server validate-store`, which creates, reads, and deletes a test secret in the configured secret manager. Run it before the first start and after any policy change. Run it where the server runs, with the server's environment.

On a host:

```bash
./cma-server validate-store -config /etc/cma-server/config.yaml
```

On Docker Compose, inside the server's container:

```bash
docker compose exec cma-server /opt/cma-server/bin/linux_amd64/cma-server validate-store -config /etc/cma-server/config.yaml
```

Arm machines need `linux_arm64` in place of `linux_amd64`. On Kubernetes, run the same command as a Job under the server's service account. In each case, success is a final line that says `pass` and exit code `0`.